**Q: I assumed I'd need to execute the Python that Claude generates to find out whether its syntax is valid. Is that how people grade it?**

Parsing is enough for a syntax check. In a Python code grader, the function that scores Claude's outputs programmatically during a prompt evaluation, you use the built-in `ast` module:

```python
import ast

def validate_python(text):
    try:
        ast.parse(text.strip())
        return 10
    except SyntaxError:
        return 0
```

`ast.parse()` takes the whitespace-stripped output and builds a Python abstract syntax tree, a structured representation of the code. When that succeeds, `validate_python` returns 10. When a `SyntaxError` is raised, it returns 0. Whether the code is accurate for the task is left to the model grader.